**Q: After I change our Claude Code managed settings, do I have to tell every developer to restart?**

Usually not. Most changes reach a running Claude Code session without a restart, on the schedule of the mechanism that delivers them. Server-managed settings are polled hourly, MDM or OS-level policy and the Windows HKCU registry value are checked every 30 minutes, and a file-based policy reloads when a file changes.

Some changes wait for the next session start:

- `forceRemoteSettingsRefresh`
- `requiredMinimumVersion`
- some server-managed settings
- some user-editable keys

If you edit `requiredMinimumVersion`, for example, sessions that are already open aren't affected, and the new value takes effect when each developer next starts a session.